Querying data, building a dashboard and managing boards or data apps can all be done from inside a Claude conversation. The Claude marketplace lists a connector for this purpose, CorralData, which joins Claude to the AI analytics platform of the same name. Its listing invites users to "Connect Claude to CorralData so it can query your data, build dashboards, and manage boards and data apps without leaving the conversation."